**Who decides who's allowed to share a screen in a Zoom Video SDK for Web session, and what are the options?**

The host does, through the share privilege, which is the setting that controls who may share. `stream.getSharePrivilege()` reads the current value, and `stream.setSharePrivilege(...)` changes it, but only the host can make that change. The values come from the `SharePrivilege` enum, imported from `@zoom/videosdk`. `Unlocked` lets anyone share, `Locked` limits sharing to the host, and `OneParticipant` allows one sharer at a time.

```javascript
import { SharePrivilege } from '@zoom/videosdk';

const privilege = stream.getSharePrivilege();

await stream.setSharePrivilege(SharePrivilege.Unlocked);       // Anyone can share
await stream.setSharePrivilege(SharePrivilege.Locked);         // Only host can share
await stream.setSharePrivilege(SharePrivilege.OneParticipant); // One at a time
```

Here `stream` is the media stream from `client.getMediaStream()`.